Sofia packages a Python agent into a container. The repository sits under `/srv/repo`, the Claude Code executable is installed in an unusual location, and she has been gluing things together with a shell wrapper that changes directory first.

Four fields of `ClaudeAgentOptions` in the Python Agent SDK replace the wrapper. `cwd` sets the current working directory, and `cli_path` gives a custom path to the Claude Code CLI executable; each accepts a string or a `Path`. `settings` is a string holding either a path to a settings file or inline JSON. All three default to `None`.

```python
from claude_agent_sdk import ClaudeAgentOptions

options = ClaudeAgentOptions(
    cwd="/srv/repo",
    cli_path="/opt/tools/claude",
    settings="/srv/config/agent-settings.json",
)
```

For further command-line arguments, `extra_args` (`dict[str, str | None]`, default `{}`) passes them directly to the CLI.